A ski resort's booking team loads last month's stored log summary and tests it against today's list of signers. It fails, though nothing on disk has changed.

The team is applying the wrong rule. In the Access Transparency transparency log (beta), the summary is a checkpoint, a signed statement that commits to every entry so far. A newly fetched checkpoint needs a valid signature from every required key, determined from Anthropic's Published key fingerprints table for the fetch date. A checkpoint that the verifier saved on an earlier run needs only one valid signature, and that signature must come from a key that was signing when the checkpoint was saved.

The verifier should therefore keep each key's dates from the published table, judge the stored checkpoint against the time it was saved, and accept it once one such signature verifies.